Black Duck Security Scanner is a plugin listed in the Claude marketplace. Its listing summarizes it as "AI-powered security vulnerability scanning via Black Duck Signal," Signal being the Black Duck offering that supplies the security analysis. The plugin can look for vulnerabilities in git changes, individual files or full projects, and the source content it scans is transmitted to Black Duck's remote analysis endpoint for processing.